**What exactly trips `content_too_large` in Claude's web fetch tool? I assumed it meant any long page.**

It has two specific triggers, and long text isn't one of them. The first is a fetched PDF that would push the request over the PDF page or size limits. PDFs and images already in the conversation count toward those limits, so removing them can let the fetch succeed. The second is content other than text, HTML, or PDF, such as a ZIP file, that the API estimates won't fit in the remaining context window. That second check doesn't apply to fetches from dynamic filtering, where Claude runs code to filter content before it reaches the context. For long text, `max_content_tokens` truncates the content; that limit doesn't cover binary content such as PDFs.